Before connecting a museum's collection-search MCP server to claude.ai, an engineer wants proof that the downloaded software came from Anthropic's release workflow. For an MCP tunnel in Claude Enterprise, cosign 3 or later checks each artifact twice: `cosign verify` for the signature and `cosign verify-attestation --type slsaprovenance1` for provenance. Both commands take the same identity and issuer flags. She runs this in bash or zsh, replacing the placeholders with digests from the MCP tunnel releases page, and deploys only on three `Verified` lines.

```bash
(
  set -- \
    --certificate-identity-regexp '^https://github\.com/anthropics/(mcp-gateway|tunnel)/\.github/workflows/publish\.yml@refs/heads/main$' \
    --certificate-oidc-issuer https://token.actions.githubusercontent.com
  for REF in \
    us-docker.pkg.dev/anthropic-public-registry/charts/tunnel@<chart-digest> \
    us-docker.pkg.dev/anthropic-public-registry/images/tunnel-gateway@<gateway-digest> \
    us-docker.pkg.dev/anthropic-public-registry/images/tunnel-client@<client-digest>
  do
    cosign verify "$@" "$REF" > /dev/null &&
      cosign verify-attestation --type slsaprovenance1 "$@" "$REF" > /dev/null &&
      echo "Verified $REF" || exit 1
  done
)
```